`data-if="name=value"` is an attribute for pages made with html-plan, a plugin in Anthropic's claude-plugins-community repository. Placed on any element, it shows that element only under the given answer to a control in a `doc-ask` decision form. It also supports `!=`, `~` for contains, and `&&`. The skill says to use it for consequences.

```html
<div data-if="retry=no"><doc-note tone="warn">Then claim 4 fires on the first failure.</doc-note></div>
```

This warning appears only when the control named `retry` has the value `no`.